Helen, a retired accountant, has no idea what to buy her teenage grandson. She has no product name and no shortlist, only the sense that he likes new technology.

A starting point is the `find-gadgets` skill, one of four skills in the Gadget Flow plugin on the Claude marketplace. It finds gadgets, products or gift ideas on Gadget Flow. The same skill can also read a Gadget Flow product page, review or blog guide, which helps when she comes across one and wants to know what it says.

Its listing describes using it when someone asks to find a gadget or gift, or asks what Gadget Flow has. After adding the plugin to Claude, Helen can write, "Find a gift on Gadget Flow for a teenager who likes technology."